`gateway.replicaCount` can be raised on Helm as the last, optional step of changing the certificate option of an MCP tunnel in Claude Enterprise. The second install, which uses the new option, may have been given a low count to stay within three tunnel clients (pods and hosts). After the first install is removed, you can raise the second install's `gateway.replicaCount` to the first install's value and apply the change.